Two environment variables supply the credentials when the Zoom plugin's Node.js transcription proxy authenticates to Zoom Scribe. `ZOOM_API_KEY` goes into the JSON Web Token's payload as `iss`, while `ZOOM_API_SECRET` is the key the token is signed with, using HS256. In this proxy, the Fast Mode Node Example from the plugin's scribe skill, the signing is done by `KJUR.jws.JWS.sign` from `jsrsasign`. The payload and secret passed to it are:

```js
JSON.stringify({ iss: process.env.ZOOM_API_KEY, iat, exp }),
process.env.ZOOM_API_SECRET,
```